# Decision guide: computer use, browser use or a direct interface

Use these questions in order when you want Claude, called through the Messages API, to work with a piece of software.

**Does the software have an MCP server, an API or a command line?**
Use it. An MCP server is a service that offers its functions to Claude as tools. Any of these three interfaces is preferable to computer use, where each screenshot stays in the conversation and makes the next step more expensive than the last.

**Does the whole task happen inside web pages?**
Choose the browser use tool. It reads and acts on the page itself, so no full desktop is required, and it fits web-only work more closely than computer use does.

**Is it a desktop app with nothing but windows and buttons?**
This is the case for computer use. Regular tools have nothing to call in such an app. With computer use, Claude looks at screenshots and decides what to click and what to type, the way a person at the keyboard would. An old drawing manager with no API and no command line, where someone clicks through the same export screens every Friday, is a typical candidate.

**Which platform do you call Claude on?**
The answer decides how you configure the tool. The status as of October 2026:

| Platform | What it offers |
|---|---|
| Claude API | The computer toolset, a beta class in the Python (1.12.0 or later) and TypeScript SDKs |
| Claude Models on Google Cloud (Google managed) | The computer toolset |
| Amazon Bedrock, Microsoft Foundry, Claude Platform on AWS | The earlier beta tool versions |

The earlier versions take a different `tools` entry, and they need a beta header, meaning a request header that switches on a beta feature.